**Q: New to releasing Claude Code plugins. Is there a command that makes the release tag for me, and can I preview it first? I'd hate to push a wrong tag.**

There is. Change into the plugin's directory, make sure an `origin` remote is configured to receive the pushed tag, and run:

```bash
claude plugin tag --push
```

You don't type the tag name: `claude plugin tag` builds it from the plugin's manifest in the `<plugin-name>--v<version>` format, producing something like `secrets-vault--v2.1.0`.

For a preview, pass `--dry-run`, which shows the plan and creates nothing:

```bash
claude plugin tag --dry-run
```

Once the tag is on the repository hosting your plugin, other plugins' version constraints can resolve against it.